A legacy Zoom integration that still authenticates with JWT has a stated destination: Server-to-Server OAuth, Zoom's method for backend automation without user interaction. The reason is deprecation. In the words of the Zoom plugin's authentication guide, "JWT apps are deprecated. Migrate to Server-to-Server OAuth". This guide is a reference file of the REST API skill in the partner-built Zoom plugin for Claude, published in the anthropics/knowledge-work-plugins GitHub repository.